**Runner works in a terminal but fails as a service**

A Claude Code self-hosted runner may start fine when you launch it manually and then fail once a supervisor such as a systemd unit launches it. Check how the two setups differ in user account, home directory, `PATH`, and memory limit. The runner, which executes cloud sessions on your infrastructure, must find git on its `PATH` and be able to write `~/.gitconfig` whenever it uses `--configure-git` or the Anthropic git proxy. Self-hosted environments are a public beta for Team and Enterprise plans.